# Showing an operator's message at Claude apps gateway sign-in

An operator of a Claude apps gateway can put a message of their own wording on Claude Code's sign-in screen and on the gateway's browser verification page. One gateway setting covers both locations, and it is called `login_notice`. Using it is optional. It first appeared in the Claude Code 2.1.319 release, dated November 6, 2026.